**I can't resize my Linux server right now. Is there a way to get the Claude Code install through without more physical RAM?**

Yes, add swap. Swap uses disk space as overflow memory, which lets the installation complete even when physical RAM is low. These four commands create a 2 GB swap file, set its permissions, format it as swap and turn it on:

```bash
sudo fallocate -l 2G /swapfile
sudo chmod 600 /swapfile
sudo mkswap /swapfile
sudo swapon /swapfile
```

With swap enabled, retry the Claude Code installation:

```bash
curl -fsSL https://claude.ai/install.sh | bash
```

Closing other processes first also frees memory. Keep in mind that Claude Code requires at least 4 GB of RAM, so a larger instance is worth using when it becomes possible.